**Giving Claude extra text without changing the visible prompt**

A Claude Code mod can attach information for Claude alone while the transcript keeps showing the user's message as typed. The extra text is appended to a list on the event, after any entries that earlier hooks contributed, so none of them are lost. In JavaScript, the mod's `prompt.submit` hook does this through the `context` field:

```javascript
next({ ...e, context: [...(e.context ?? []), extraText] })
```